**The `user_profile_id` filter on List Review Cases**

`user_profile_id` is a query parameter of the Claude API's beta List Review Cases endpoint (`GET /v1/compliance/review/cases`). It keeps only compliance review cases in which some flagged message has that ID as its `user_profile_id`. A matching case may also contain messages from other user profiles. Once its messages' `user_profile_id` is null, a case no longer matches. If the ID fits no reachable case, the response contains no cases.

```
GET /v1/compliance/review/cases?user_profile_id=<profile id>
```